How many seats to buy is the question in front of a procurement officer planning a company-wide AI purchase, and she wants a real example of how fast they get claimed. Anthropic's Jamf case study reports that demand for Claude Enterprise outpaced supply at that company. The first 1,000 licenses were assigned within four weeks. A waitlist of more than 200 employees built up in days. At the time of the case study, Jamf was expanding to 2,000 licenses. It was also already past its 2026 goal of 60% active usage across the organization. These figures describe one company, a large software business that manages and secures Apple devices for more than 70,000 customers.